A configuration file in a sailing-school app has grown to seven blocks, one for each place the app can reach Claude. Each block holds a flag and a model list that decide whether students see the seamanship-manual passage under an answer. Henrik wants to know whether the blocks need to differ.

The flag controls citations, the Claude Platform feature that returns the exact passages behind each claim. Its listed support is identical on all seven platforms: Messages API, status Available, all models. The seven are the Claude API, Amazon Bedrock, Amazon Bedrock (bedrock-runtime), Claude Platform on AWS, Claude Models on Google Cloud (Anthropic managed), Claude Models on Google Cloud (Google managed) and Microsoft Foundry.

Henrik replaces the seven flags with one rule: a Messages API request enables `citations` on its `document` blocks. The rule covers the Messages API only, since Claude Managed Agents does not offer citations.